**Budgeting compliance work for a Claude API product that handles PHI. Do I plan for one arrangement or two, HIPAA plus zero retention?**

Plan for one. When an organization handles protected health information (PHI), HIPAA readiness is the Claude API arrangement to use, and you don't need zero data retention (ZDR) alongside it. The two arrangements take different approaches. Legacy ZDR is about not storing prompts or responses at rest once the API response is returned, apart from what law or misuse enforcement requires. HIPAA readiness does not require immediate deletion. It applies a wider set of privacy and security safeguards than ZDR, namely encryption, access controls, and audit logging, and these protect the PHI throughout its lifecycle. It covers only the features that the feature eligibility table lists as eligible.